**We're on Claude Platform on AWS. Do I make my API key in the Claude Console like everyone else?**

No. Claude Platform on AWS has its own API keys, and the place to create them is the AWS Console.

The API keys page in the Claude Console (`platform.claude.com/keys/api-keys`) is where Developer API keys are created: personal keys, service account keys, and legacy workspace keys. Claude Platform on AWS is a special case. When you set up an integration there, go to the AWS Console for the key, then follow the API key authentication instructions for Claude Platform on AWS to send it with your requests.